**Who stops the work item?**

*If I turn off the poller's auto-stop, won't my work items be left running? This is for a Claude Managed Agents self-hosted sandbox where each claimed item goes to the SDK's item handler.*

They won't be. `handle_item()`, which services one already-claimed work item, force-stops that item on its own. Auto-stop is the poller option that posts a stop signal after the iterator exits, and it should be off whenever the handler owns the stop. The spelling depends on the SDK language:

| Language | Poller setting | Handler |
|---|---|---|
| Python | `auto_stop=False` | `handle_item()` |
| TypeScript | `autoStop: false` | `handleItem()` |
| Go | `AutoStop: param.NewOpt(false)` | `HandleItem()` |

Webhook-driven drain loops, which empty the queue after a `session.status_run_started` delivery, use this setting in all three languages.